Before rolling anything out to two hundred laptops, an IT administrator named Fatima wants to try Claude Desktop on her own machine against the company's Google Cloud project. She has searched the app for a place to tell it where to send requests.

Claude Desktop has an in-app configuration window for this, under **Developer → Configure Third-Party Inference…**. In its **Connection** section she sets **Inference provider** to **Vertex AI**. That is the choice for Claude Models on Google Cloud (Google managed), where Google operates Claude as part of Agent Platform, formerly Vertex AI.

Selecting the provider is only the start of the manual setup. Fatima still fills in the Vertex AI credentials card with the project ID, a region and exactly one credential source, and she adds at least one model under Models.